**From Patch Tuesday to Splashtop sessions, by asking Claude**

Preparing for Patch Tuesday, checking compliance posture and driving a Splashtop remote-control session are tasks that an Automox user can carry out through requests to Claude, according to a listing in the Claude marketplace. The same listing names three further tasks: running policies, managing devices and browsing the worklet catalog. The plugin it describes is the official Automox MCP server, where MCP stands for Model Context Protocol.